Anthropic's Artifacts page sorts the Claude Artifacts tools by three uses. "Show your numbers" lists Claude Slides, Claude Dashboards (beta) and Claude Motion (beta). "Pitch and launch an idea" lists Claude Design, Claude Docs, Claude Slides and Claude Motion (beta). "Keep the team aligned" lists Claude Docs, Claude Dashboards (beta) and Claude Slides. Claude Slides is the one tool that appears in all three groups.